**Our network wants a client certificate on connections (mutual TLS). I have a cert file and a key file that's password-protected. Where do these go in Claude Code?**

Claude Code takes them through environment variables. For mTLS authentication, point `CLAUDE_CODE_CLIENT_CERT` at the client certificate file and `CLAUDE_CODE_CLIENT_KEY` at the client private key file. Since your key is encrypted, also supply its passphrase in `CLAUDE_CODE_CLIENT_KEY_PASSPHRASE`. That third variable is optional and is meant for encrypted keys.

```bash
export CLAUDE_CODE_CLIENT_CERT="/home/you/certs/client.crt"
export CLAUDE_CODE_CLIENT_KEY="/home/you/certs/client.key"
export CLAUDE_CODE_CLIENT_KEY_PASSPHRASE="your-passphrase"
claude
```

If you put the paths under the `env` key of a `settings.json` file, write them as absolute paths, because `~` and `$HOME` are not expanded there.